**Can I put a ceiling on effort in Claude Code? Half our team goes through Bedrock, so it has to work there too.**

Yes. Claude Code 2.1.267 added a setting called `maxEffortLevel` that caps the effort level. The cap applies on every provider, and Bedrock, Vertex and Foundry are included, so your Bedrock users are covered along with everyone else.

There are two places to set it. It can go at the top level of the settings, or it can be given per model under `modelSettings`. The setting is an upper limit and doesn't fix everyone at one level: users remain free to pick a level lower than the cap.